**Python SDK: what's a clean way to catch Agent Skill errors on a Claude Messages call without swallowing everything else?**

Catch `anthropic.BadRequestError` around the `client.messages.create(...)` call, then test whether the error text contains `"skill"`. If it does, run your Skill-specific handling. If it doesn't, re-raise, so that unrelated bad requests still surface. The request itself lists the Skill in `container` and enables the code execution tool, which Skills require:

```python
import anthropic

client = anthropic.Anthropic()

try:
    response = client.messages.create(
        model="claude-opus-5-6",
        max_tokens=4096,
        container={
            "skills": [
                {
                    "type": "custom",
                    "skill_id": "skill_01AbCdEfGhIjKlMnOpQrStUv",
                    "version": "latest",
                }
            ]
        },
        messages=[{"role": "user", "content": "Process data"}],
        tools=[{"type": "code_execution_20250825", "name": "code_execution"}],
    )
except anthropic.BadRequestError as e:
    if "skill" in str(e):
        print(f"Skill error: {e}")
    else:
        raise
```

Put your own recovery logic where the `print` call is.